**Q: Two Zoom RTMS symptoms across my test runs: sometimes no media arrives at all, other times I get duplicate streams. Where do I look for each?**

They have different likely causes in the fast decision tree of the RTMS 5-Minute Preflight Runbook, part of the Zoom plugin in anthropics/knowledge-work-plugins. No media at all points to a lifecycle event, such as `meeting.rtms_started`, not being received, or to a wrong webhook route. Duplicate streams point to a delayed webhook response or to a missing active-session guard. For the duplicates, the runbook's related advice is to respond `200` to webhooks immediately, since slow responses can trigger retries, and to track one active connection per stream or session reference.